**We're building an Agent Skill that runs our test suite. What should go in the name field?**

Try `testing-code`. Anthropic suggests the gerund form for Agent Skill names, meaning a verb with -ing, since that form makes clear which activity or capability the Skill gives Claude. Other names in the same style are `writing-documentation`, `managing-databases`, `analyzing-spreadsheets` and `processing-pdfs`. The gerund is a suggestion, but the character set is a rule: the `name` field in the `SKILL.md` frontmatter may contain only lowercase letters, numbers and hyphens. That excludes spaces, capitals and underscores, so `Testing Code` and `testing_code` don't fit.

```yaml
name: testing-code
```